Zero data retention (ZDR) approval for an end customer, granted by Anthropic after an application through a vendor's enrollment link, covers internal use only. If that end customer also serves Claude to customers of its own, those requests don't get ZDR. The vendor on the Claude API sends the internal-use requests through its workspace with ZDR and keeps the others in its workspace with 30-day retention.